**Is there a ready-made Claude Code slash command where I just type what's broken and Claude fixes it?**

Anthropic's plugin-dev plugin, in the claude-plugins-official repository, has one among the simple examples of its command-development skill. It is called `/quick-fix` and lives at `.claude/commands/quick-fix.md`. The file opens like this:

```markdown
---
description: Quick fix for common issues
argument-hint: [issue-description]
model: haiku
---

Quickly fix: $ARGUMENTS
```

The block between the `---` lines is YAML frontmatter. It describes the command, documents the expected argument and selects `haiku` as the model. `$ARGUMENTS` stands for the problem description you type after the command name. Two sample invocations are `/quick-fix button not responding to clicks` and `/quick-fix typo in error message`.